**Code review: automation scripts after upgrading to Claude Code 2.1.271**

A pull request updates a team's scripts for Claude Code 2.1.271 (September 14, 2026). It contains these lines, with `<plugin>` standing for the plugin being updated:

```bash
claude plugin update <plugin> -y
claude self-hosted-runner --drain-marker-file /tmp/drain
claude mcp serve
```

**Line 1.** Consider replacing `-y`. This version added `--accept-command <sha256>` to `claude plugin install` and `claude plugin update`. It accepted exactly the command that a previous `--json` run displayed, which suits a script in which someone looks at the command before approving it:

```bash
claude plugin update <plugin> --json
claude plugin update <plugin> --accept-command <sha256>
```

**Line 2.** The pull request description says that this flag makes the runner shut down differently. That claim should be removed, because the flag was released as telemetry only. When the file existed at a SIGTERM drain, the runner reported its exit to the server as a host drain.

**Line 3.** The description proposes adding artificial output to long commands so that MCP clients don't time out. Version 2.1.271 addressed this in `claude mcp serve`: a running tool call sent a progress update every 30 seconds, so idle timeouts no longer aborted a long command that printed nothing.

**General comment.** The description also mentions a single-prompt `-p` job that relies on the Monitor tool's `persistent` option. The release replaced that no-timeout option with mandatory deadlines. A watch lasted at most 10 minutes in `-p` runs and at most 30 minutes otherwise, and Claude was notified to re-arm it.